Annotation precedence in the Claude Java SDK settles conflicts between the two annotation families that can shape a structured outputs JSON schema. One family is Jackson Databind, with annotations such as `@JsonPropertyDescription`. The other is Swagger Core (OpenAPI 3), with `@Schema` and `@ArraySchema`. You can use both families in your schema classes. Whenever an annotation from each sets the same schema field, the SDK uses the Jackson one.